**stub: an accounting plugin in the Claude marketplace**

The Claude marketplace on claude.com carries a plugin called stub, whose listing sums it up in five words: "Super simple AI native accounting." The listing makes one broad claim about scope, which reads: "Do any accounting operation via MCP, if it's possible in the application it's possible by AI." MCP is the Model Context Protocol, the route by which the AI reaches stub's operations. The claim sets the stub application as the measure: whatever can be done there can, according to the listing, also be done by AI.

Below that statement, the listing names tools, the individual operations that the plugin offers. Each tool name begins with a verb and continues with the thing acted on.

Four of the names concern sales tax:

- `add_document_item_salestax`
- `add_entity_salestax`
- `add_entity_salestaxes`
- `add_salestax_to_entities`

The middle two differ only in their ending, one being singular and the other plural. All four write "salestax" as a single word, and three of them refer to an entity or entities while the first refers to a document item.

Two further tools share the `add_` prefix without mentioning tax. These are `add_document_line` and `add_journal_line`, both of which name a line, one on a document and one in a journal. Two more stand apart because no other listed tool uses their verbs: `attach_file` and `clear_entity_tags`.

The stub listing gives these tools by name only, so the names are the guide it offers to what each tool covers.